**Q: I'm new to the Claude API and found this in a response from Claude Fable 5.2. How do I read it, and which message does the path point at?**

```json
{"type": "thinking_dropped", "path": "messages.7.content.0", "reason": "prefix_binding_mismatch"}
```

That is an entry from `input_transformations`, the response field enabled by the beta header `thinking-binding-controls-2026-08-01`. It reports on preserved thinking, the check that ties each thinking block to the conversation that produced it.

The type `thinking_dropped` means the API removed that thinking block. The `path` indexes the `messages` array exactly as you sent it, so look at `messages[7]`, content block 0, in your own request body. The reason `prefix_binding_mismatch` says that the history before the block changed between the time it was created and this request.